Devon, a DevOps engineer, already set an environment variable to `0` on his team's machines to keep Claude Code from asking the model provider to vet its actions. He figures that this also covers Claude Desktop on the company's LLM gateway.

The variable is `CLAUDE_CODE_AUTO_MODE_SERVER`, and relying on it isn't enough. Claude Desktop has its own setting, **Server-side Auto mode checks**, which controls whether the provider reviews Claude's actions in Auto mode. That setting takes priority over the Claude Code variable.

To turn the checks off, Devon sets `inferenceGatewayAutoModeServerChecks` to `false` wherever the device's gateway settings are held, even where the variable is already `0`. Users then quit and reopen Claude Desktop. Claude Code's built-in safety check reviews Auto mode's actions in the meantime, but it ends for all organizations on February 16, 2027, so this works only as a stopgap.